Hana is exposing her company's workshop agenda through an MCP server so colleagues can attach it in Claude Code. She stalls on naming: the booking system serves the agenda at `/events/spring-workshop/agenda`, and she assumes the MCP side must reuse that path.

It doesn't. An MCP resource, meaning data a server offers for attaching, always needs an address, which developers call a URI, and the person writing the MCP server chooses it. The address is free to differ from anything in the system that stores the data. Hana can use `agenda://spring-workshop` while her function still calls the booking system's own path. In version 2 of the MCP Python SDK, the address goes in the decorator above the function:

```python
@mcp.resource("agenda://spring-workshop", mime_type="text/markdown")
```

The MCP specification says not to begin the address with `https://` unless an app could fetch the data straight from the web without the server.